Eight level 1 headings fill pages 6-17 of an equity research report produced with Anthropic's initiating-coverage skill. They start with Company Overview, Company History and Management Team, continue through Products & Services and Customers & Go-to-Market, and end with Industry Overview, Competitive Landscape and Market Opportunity. The text under each is taken verbatim from the company research written in Task 1. The skill's name for this block of the report is Company 101.